# Deciding whether to run the judge-setup prompt in the Claude Code Migration Kit

The Claude Code Migration Kit (GitHub repository anthropics/code-migration-kit-with-claude-code) holds prompts, templates and scripts for large-scale language migrations with Claude Code. One of its prompts, `prompts/00b-judge-setup.md`, builds a **judge**: a single harness that evaluates the original code and the port on equal terms. Until a judge exists, the kit says, a migration has no exit condition, and "are we done?" gets a feeling for an answer instead of a mechanical result.

**Has the feasibility gate signed off "migrate"?** If not, it is too early. The prompt needs a signed-off feasibility verdict and the call #3 test census, which records which tests hit the public surface and which import internals.

**Does your suite already exercise the public surface, or already live in a third language?** Then you have your judge. Skip 00b and carry that suite into Step 6.

**Did call #3 of the feasibility report find too few public-surface tests to judge parity?** Run 00b before Step 1. The prompt calls this the common case. Fill in its two placeholders, `[target language]` and `[reviewer model]`, taking the reviewer model from the Model plan signed off at the feasibility gate.

**Could the judge wait until the end?** The kit argues against waiting. It treats the original code as the executable spec and the judge as the way to query that spec, so the harness should be built while the old code still runs and nothing has been translated to bias the work. Runs 1–3 of the kit built their judge inside Step 6, which is the late-judge failure that 00b exists to prevent.

**How far can the result be trusted?** The prompt is marked "Designed, not yet dogfooded," and its output is to be treated as a draft to debug, not a verdict to believe.